Claude Tag, under which Claude responds in Slack channels and threads, gained three native Slack features in the Claude Code 2.1.280 release. Claude's threads in channels received Slack's Working indicator, its Stop button and a thread title. The indicator stays up until Claude finishes, and pressing Stop interrupts the task.